**Reading a `workflow_run.error` typed `max_workflow_runs_error`**

When `error.type` on a `workflow_run.error` event is `max_workflow_runs_error`, a Claude Managed Agents session (beta) was full at the moment its agent tried to start a workflow run, an execution of an agent-written program. Full means the maximum number of open runs, 10 by default, and idle runs occupy places just as working ones do. The server refused the start, and the agent learned of the refusal through an error on its tool call.